**Q: Non-Opus models with service tier support on the Claude API. Names and IDs?**

Three of them, all through the Messages API:

- Claude Fable 5: `claude-fable-5`
- Claude Sonnet 4.6: `claude-sonnet-4-6`
- Claude Haiku 4.5: `claude-haiku-4-5-20251001`

The other supported models belong to the Opus family. Service tiers are the legacy system that separates Priority Tier, whose requests the API prioritizes over all others, from standard tier, the best-effort default. Being on this list means a model can be used with the feature. Actually getting Priority Tier on, say, Claude Haiku 4.5 takes an existing commitment for that model version, and new commitments aren't available for purchase. Managed Agents doesn't offer service tiers.